An account director is responsible for what his team spends on behalf of clients. A junior planner suggests running their ad campaigns through an AI assistant, and his first worry is simple: could a budget be raised or an audience altered before anyone has looked at it?

The plugin in question is Display & Video 360 by Markifact, listed in the Claude marketplace on claude.com, which lets users create, manage and report on Display & Video 360 (DV360) in Claude. Its listing addresses his concern in one sentence: "Every change waits for your approval."

By Markifact's account, then, a change that the plugin makes in DV360 is held until the user approves it. The word "every" covers the work that the listing describes, such as building campaigns, insertion orders and line items, or managing budgets, pacing and targeting. The planner using the plugin would be the one asked to approve.